The `multiagent` block in a Claude Managed Agents agent definition (beta) is where multiagent features are set up, and it has a `type`. With the `multiagent_20261001` type, the agent can use subagents (delegated tasks), dynamic workflows (background programs running many agents), and an advisor model together. Each of the three can be turned on or off. Amazon Bedrock does not offer this type.

```json
{
  "multiagent": { "type": "multiagent_20261001" }
}
```